**`POST /api/v1/provisioning/alert-rules`: request body**

This Grafana endpoint creates a Grafana-managed alert rule. The grafana-api skill's reference (`grafana` plugin, `anthropics/claude-tag-plugins`) lists eleven top-level body fields: `title`, `folderUID`, `ruleGroup`, `condition`, `data`, `noDataState`, `execErrState`, `for`, `keepFiringFor`, `labels` and `annotations`. The `data` field is an array, and each of its entries has `refId`, `relativeTimeRange`, `datasourceUid` and a `model` object. The shape, shown with keys only:

```
{"title","folderUID","ruleGroup","condition","data":[{"refId","relativeTimeRange","datasourceUid","model":{...}}],"noDataState","execErrState","for","keepFiringFor","labels","annotations"}
```